A Verification Portal enrollment link is usable by anyone who holds it until it expires, so give it only to the end customer it was created for. Send it to an admin or owner of that customer's Anthropic organization, because only those roles can link a user profile, the record that identifies the customer's Claude API traffic. Anyone else sees **Admin access needed**. That person can switch to an organization where they are an admin or owner.